**I set up the Linear bridge for Claude Managed Agents back when it was in claude-cookbooks. Was it redesigned when it moved, or is it mostly the same thing?**

According to the README left in claude-cookbooks, the Linear × Claude Managed Agents bridge works the same way in claude-quickstarts, but four things changed in the move:

1. **Setup:** the agent and environment are defined in `agents/linear-assistant/*.yaml` and created with `./agents/setup.sh` and the `ant` CLI.
2. **Webhook route:** the Anthropic webhook route is `/managed-agents/webhook`, replacing `/cma-webhook`.
3. **Configuration file:** settings are read from `.env` instead of `.env.local`.
4. **Who may install:** the first Linear workspace to install the agent owns the bridge, and other workspaces are refused unless they are listed in `LINEAR_ALLOWED_ORG_IDS`.